BrowserStack's plugin in the Claude marketplace connects the BrowserStack Test Platform to AI tools a team already uses, and its listing names IDEs, LLMs and agentic workflows as examples. The listing claims this means less context switching, because all project context stays in one place and actions can be triggered directly from the IDE or LLM.